**Anthropic's example unsafe categories for Claude moderation, A to V**

The example set of unsafe categories that Anthropic defines for content moderation with Claude has 12 entries, each paired with a definition in the prompt:

1. Child Exploitation
2. Conspiracy Theories
3. Hate
4. Indiscriminate Weapons
5. Intellectual Property
6. Non-Violent Crimes
7. Privacy
8. Self-Harm
9. Sex Crimes
10. Sexual Content
11. Specialized Advice
12. Violent Crimes

These names are the keys of a Python dictionary that the `moderate_message_with_definitions` function formats and sends through the Claude API along with the message to be checked.